The `bedrock:` IAM actions for Claude Managed Agents are the feature's own set of actions on Amazon Bedrock, where it is in beta. Two roles are in play when permissions are assigned. One signs the developer's requests, and the other is the role a session runs as. Their permission needs differ, and AWS's guide to Claude Managed Agents lists what each role requires.